Adding a `billing_policy` field to a Claude API request body, in order to say whether the developer or a linked customer pays, brings one extra requirement: the request has to carry a beta header. Calls that leave the field out have no such requirement. The reason is that Linked billing, the feature behind `billing_policy`, has beta status on the Claude API, and the header value that goes with it is `user-profiles-billing-2026-10-01`.